**A draft landed on my desk with a reference list I don't trust. Some entries lack DOIs and a few might be made up. Can Claude help me check them?**

With the OpenAlex connector added, it can, according to OpenAlex's listing in the Claude marketplace. The listing says you can paste a bibliography into Claude and have every reference checked against the OpenAlex index, which it describes as covering more than 250 million works, including journal articles, preprints, books and datasets. The check has two results that match your problem: DOIs get filled in, and fabricated citations get flagged. To use the connector, you sign in with a free OpenAlex account.